**Change-impact table: what an administrative action does to live sessions**

Operators of Claude Managed Agents (vaults are in beta, header `managed-agents-2026-04-01`) often change credentials while agents are working. A vault groups one end user's credentials, and a session references it at creation. The platform re-resolves credentials periodically, so none of the changes below requires restarting a session.

| Action | Effect on a running session | Webhook events |
| --- | --- | --- |
| Archive one credential | Takes effect on re-resolution | `vault_credential.archived` |
| Delete one credential | Takes effect on re-resolution | `vault_credential.deleted` |
| Archive the vault | The session continues; future sessions that reference the vault fail | `vault.archived`, plus `vault_credential.archived` for each credential |
| Delete the vault | Its credentials' deletion takes effect on re-resolution | `vault.deleted`, plus `vault_credential.deleted` for each credential |

Rotating a secret reaches running sessions through the same mechanism. So does editing `injection_location`, the setting on environment variable credentials that chooses request headers, the request body or both for secret substitution. The new locations govern the session's subsequent outbound requests.

Three consequences deserve attention.

**Credential events have two possible origins.** A `vault_credential.archived` event may follow a direct action on that credential or the archival of its vault. Archiving a vault with three credentials yields one vault event and three credential events. Other webhook events exist beyond those in the table.

**Some edits are really replacements.** `mcp_server_url`, `secret_name`, `token_endpoint` and `client_id` are locked after creation. Changing one means archiving the credential and creating a new one, so expect a `vault_credential.archived` event during that work.

**Multiagent sessions share the impact.** Vault credentials apply to every thread of such a session. Any agent whose own definition declares the matching MCP server authenticates with the credential, so a change to it concerns all of those agents.